`srt-proxy`, the standalone proxy in Anthropic's Sandbox Runtime (srt), needs Node 22.12 or later, or Bun 1.4 or later (1.4.4 with `--parent-proxy`). An older Bun can neither take a handed listening socket nor terminate TLS in-process. Given `--ca-fd` on such a Bun, the proxy refuses to start, exits with code 2 and writes to stderr:

```
srt proxy: tlsTerminate needs Node, or Bun 1.4 or later (this is Bun <version>)
```

Without `--ca-fd`, on a loopback `--listen`, it serves only plain HTTP there and refuses every CONNECT.